**Runbook: Surveying a Repository Before Upgrading `anthropic` from 0.x to 1.x (Python)**

Run this survey before editing any file. It establishes which dependency files are involved and how much of the upgrade applies.

**1. List the dependency files at the project root.** Whenever code beneath the root is being upgraded, these files are part of the job, even if the request only named a subdirectory such as `src/`:

- `pyproject.toml`
- `requirements*.txt`
- `setup.py` / `setup.cfg`
- `Pipfile`
- `uv.lock`
- `poetry.lock`

**2. Read the declared version.** Find the `anthropic` entry in whichever of those files exist and write down the requirement.

**3. Read the installed version.** If you have a project environment to run in, ask the package directly:

```bash
python -c "import anthropic; print(anthropic.__version__)"
```

With no environment available, the declared requirement is the only reading you have.

**4. Classify the repository.**

| Finding | What the upgrade consists of |
|---|---|
| The project is on a 0.x release | Bump the dependency and update the code that calls the SDK |
| The project is already on 1.x | Leave the version alone; clean up the call sites only |
| No file in scope declares `anthropic` | Update the code, create no manifest, and report the install command |

The last row covers two situations: a bare directory of scripts, and a project that receives `anthropic` transitively, meaning that another dependency pulls it in. In both, the person who runs the code installs the package by command.